The answer `found` tells an AI security server that a file frame's `labels` list holds the Microsoft Purview labels Anthropic found, at most 16. This applies to the beta file checks of Claude Enterprise Inference hooks. A Python check on that list denies on a match:

```python
def matches_blocked(labels, blocked_guids):
    return any(label["label_id"] in blocked_guids for label in labels)
```

`blocked_guids` needs the GUID of every sublabel as well as its parent, because a file names only the label that was applied. A `False` result isn't proof that the file lacks those labels, since the list can be empty or incomplete.